A company sells an AI writing tutor to schools and reaches Claude through more than one cloud vendor. The team wants each school's requests tied to that school, and assumes one setup will copy across every vendor unchanged.

User profiles are the Claude Platform feature for this: a request that carries a user profile ID is attributed to an end customer. Setup depends on the cloud platform, which settles three questions:

1. Which organization holds the user profiles?
2. What must be linked to that organization first?
3. Where does each request carry the ID?

The answers differ. On Amazon Bedrock, profiles usually live in a Claude API organization, each AWS account that sends IDs is linked first, and the ID goes in the request body. On Claude Platform on AWS, profiles created in that platform's own organization need no link, and the ID goes in the `anthropic-user-profile-id` header.